Evals that still fall short with Claude Opus 5.6 at `xhigh` or `max` effort, the parameter that trades intelligence for speed and cost, are the signal to move up on demanding reasoning or long-horizon agentic work. The next step is the Fable line. A team making that move can read about pricing, supported features and breaking changes, all of which Anthropic documents for the newest Fable release. Data retention requirements also need a look if the organization has a zero data retention (ZDR) arrangement. The release in question is Claude Fable 5.2 (`claude-fable-5-2`).